A Claude Code on the web session, meaning a coding session that Claude runs on Anthropic-managed cloud infrastructure, gets its own isolated environment. Each session offers real-time progress tracking. The user can also actively steer Claude to adjust course while it is working through tasks. Anthropic described these properties when it announced the feature, which is now called cloud sessions, on October 20, 2025.